Halfway through a session, a text-adventure game needs its narrator to turn more ominous. The developer's approach has been to swap out the opening system prompt at that moment, and the game is now moving to Claude Opus 5.6.

That swap is an edit, and it can fail the prefix check on Claude Opus 5.6. The check confirms that the `system` prompt, `tools` and messages ahead of a returned thinking block are unchanged. The append-only replacement, on a supported platform, is to add a message with `role: "system"` at the end of the conversation, carrying the new narration instructions. The original prompt stays intact, and prompt cache hits are kept as well.

Timing depends on the starting model. Claude Opus 4.7, 4.6, 4.5, 4.1 and Claude Sonnet 5 don't support these messages, so a game running on one of them makes this change when it switches to Claude Opus 5.6.